**Q: I'm writing a Claude Code mod. How can it read the text that the user highlighted?**

Call `$.ui.selection()`, which Claude Code 2.1.288 added for mods. Claude Mods, introduced in 2.1.287, let plugins modify deeper behavior in Claude Code.

```js
$.ui.selection()
```

The call returns the text last selected in fullscreen mode. When the selection lies within one transcript row, it also returns that row. Both conditions matter for your code: the text comes from a fullscreen-mode selection, and the row is included when the selection fits inside a single transcript row.